`handleSessionEnded` runs on the `session.ended` webhook event in the Zoom plugin's minutes-calculation guide (anthropics/knowledge-work-plugins). Any participant without a recorded leave time receives the session's `end_time` as that time. The function then totals participant-minutes, pushes a record onto the `usageRecords` array and deletes the session from the `activeSessions` Map.

```javascript
const endTime = new Date(object.end_time);
let totalMinutes = 0;

session.participants.forEach((participant, participantId) => {
  if (!participant.leaveTime) {
    participant.leaveTime = endTime;
  }
  const duration = (participant.leaveTime - participant.joinTime) / 1000 / 60;
  totalMinutes += duration;
});
```